Unfix Parameters, Strategy 1 of the Problem Inversion Strategies reference in Anthropic's Bio-Research plugin, comes with an example from a lecture. A project on spatial transcriptomics of APC-T cell interactions (APC meaning antigen-presenting cell) in the tumor microenvironment is stuck, with technique, cell types and context all fixed. Unfixing the technique asks what else could measure these interactions. Unfixing the cell types asks what other interactions matter in tumors. Unfixing the context asks where else APC-T interactions matter.